**Keeping a library of hundreds of skills concise**

Duplication, overlapping instructions and token inefficiency are the three problems that one media agency checks for as its Claude skills library grows into the hundreds. CTO Ben Vincent said over-enthusiastic agent creation had made versions 2, 3 and 4 of the library unwieldy. The agency responded with a skill that reviews all the others and suggests consolidations and rewrites, asking, in Vincent's words, "have you done this in a clean way, is it concise?" Brainlabs calls this Claude-powered tool its "skills auditor," per Anthropic's case study.